Claude Sonnet 5.6 offers a context window of 1M tokens and can generate up to 128K tokens of output, a limit that applies to the synchronous Messages API. Input may be text and images, while output is text. October 2026 is both its training data cutoff and its reliable knowledge cutoff, the date through which the model's knowledge is most extensive and reliable.